**Q: Session streaming in Managed Agents ends in `/events/stream`, so I take it a thread's stream is `/threads/{thread_id}/events/stream`?**

No, the thread path is shorter than that. In the Claude Managed Agents beta Sessions API, Stream Session Thread Events puts `/stream` directly after the thread ID, with no `/events` segment between them. The `/events` segment appears in the endpoint that lists a thread's events, List Session Thread Events.

```
GET /v1/sessions/{session_id}/threads/{thread_id}/events
GET /v1/sessions/{session_id}/threads/{thread_id}/stream
```

The first line lists a single thread's events and the second streams them. Your session-level path is correct: the event stream for the session is `GET /v1/sessions/{session_id}/events/stream`.